**Q: Our app already has its own chat IDs. Can I get them onto the OpenTelemetry spans from the Anthropic SDK, rather than the Managed Agents thread ID?**

Yes. The Anthropic SDK has a conversation ID option for this. By default, the span attribute `gen_ai.conversation.id` holds the ID of the Managed Agents session thread that the span belongs to. Setting the option replaces that value with your own conversation ID.

The option is named `conversation_id`, with these spellings in some languages:

| SDK language | Name |
| --- | --- |
| TypeScript, Java, PHP | `conversationId` |
| C# | `ConversationId` |
| Go | `option.WithOpenTelemetryConversationID()` |

Setting it also fills the attribute on SDK spans that have no thread, where it would otherwise be absent.